**Q: I'm new to building agents on Claude. Can someone explain in plain terms what message threads actually does?**

Message threads is a feature of Anthropic's Messages API that changes how much of a conversation your agent transmits. Without it, an agent resends the full conversation history on every turn. With message threads, the agent sends the conversation once, and from then on it sends only what is new since the last turn. The benefit is lower latency in long-running sessions, because the API receives only the new material each time. Anthropic announced the feature in public beta on the Claude Platform on November 2, 2026.